**How `!` commands in Plugin text affect classification**

Claude Code can run a shell command marked with `!` when it loads the skill or command text that contains it. The Plugins API for Claude Enterprise organizations takes that into account, along with text that an argument or plugin option could turn into such a command. The check can extend to any file called `SKILL.md`, and to all Markdown files when the server is unable to determine which ones Claude Code would load. A version with this text, if it is not already `remote` through an MCP server or CLI, has its `reach` set to `privileged`.